`auto_update = false` under `[update]` in config.toml turns off the background check for updates in the Claude Science desktop app:

```toml
[update]
auto_update = false
```

Members can still check for and install updates from inside Claude Science, and admins should tell them to do so when Anthropic raises the minimum supported version, because Claude doesn't reply on versions below it. On a Mac where Claude Science opens in its own window, the key requires version 0.1.69 or later. Access to this standalone app ended on December 16, 2026 (January 8, 2027 for Enterprise).